A team that depends on a meeting notetaker, a chat assistant, or the AI inside its documents can learn three things about that tool: whether it currently works as a personal tool or nearer to a teammate, what the team likely loses or keeps re-explaining as a result, and which smallest change would bring it a step closer to teammate. Those are the results of "Tool or teammate?", an exercise in Claude Academy's Building Effective Human-Agent Teams course.